**Q: Does turning on auto mode in Claude Code delete my `python:*` allow rule from settings?**

No. Settings files aren't modified. What changes is whether the rule is applied. In auto mode, each tool call goes through a classifier that blocks harmful actions, and your permission rules still fire before that classifier, with one exception: allow rules broad enough to grant arbitrary code execution, such as this one.

```
python:*
```

Rules of that kind are set aside while auto mode is on, because they would let commands skip the classifier entirely. The rule stays in your settings file and applies again the moment you switch to another mode.